Authorizing his accounting software took a landscaper longer than he expected, and now he wonders whether setup will jump ahead to questions to make up the time. Under the smb-onboard skill in Anthropic's Small Business plugin, it should not. The skill tells Claude to run the prove-value step, a short live demo on the newly connected tool, after the connection and before the interview. This applies every time, without exception, even when the connection took a long time.

In the skill's QuickBooks example, Claude says: "QuickBooks is live. Let me pull your last 30 days of cash flow — takes about 10 seconds." It runs cash-flow-snapshot and shows the results. Only then does it begin the interview questions. The order matters because the demo is what makes the owner trust that finishing setup is worthwhile.